**Q: Priority order of Claude Code managed settings sources?**

From highest priority to lowest:

1. Remote settings, which arrive from claude.ai as server-managed settings or through a Claude apps gateway.
2. MDM or OS-level policies: the macOS plist or the Windows HKLM registry key.
3. Managed settings files, with `managed-settings.json` and `managed-settings.d/*.json` merged into one source.
4. The HKCU registry, on Windows and, under `wslInheritsWindowsSettings` conditions, on WSL.

This order holds whether `managedSourcesBehavior` is `"first-wins"` (the default) or `"merge"` (Claude Code v2.1.242 or later). Two caveats apply. With a provider or `ANTHROPIC_BASE_URL` set, Claude Code may skip remote settings. HKCU is selected only when no admin document is present above it and no host-supplied parent settings supply a restrictive key.